**Q: My Compliance API job lists local sessions fine, but fetching their messages returns 503. We're on Claude Enterprise with our own encryption key. Could the key be involved?**

Yes, that pattern matches what happens when the key can't be used. With a customer-managed encryption key (CMEK) on Claude Enterprise, the Compliance API's local session transcripts, which come from sessions on users' machines, are encrypted with your key. If your key can't be used, the messages endpoint responds with 503 Service Unavailable instead of transcript content.

Session metadata is still listed in that situation, so a working session list doesn't show that the key is usable. Check whether your key is available when listing succeeds and transcript retrieval returns 503.